**What problem does PDF.net claim to solve by plugging into Claude?**

The PDF.net listing in the Claude marketplace argues that "Working with PDFs can be slow," and it points to four sources of friction. People convert a file to Word in order to edit it, switch tools to merge files, pay extra to translate, and dig through folders to find the file they need. The listing's answer is that "pdf.net puts all of it in one chat." That is the listing's own pitch for the plugin, which it supports by describing in-place editing, merging, translation and a pdf.net library that stays connected to Claude.